**The standard profile**

The standard profile is the set of recommended values that Claude's Compliance API uses when it evaluates security posture through `GET /v1/compliance/organizations/{organization_id}/security_posture`. Every organization is rated under this profile. When an automatic control, meaning one that reads a value from the organization, is checked against a recommended value, the recommendation comes from the standard profile. A control's `desired_state` field shows the recommended value as display text, or null when there is none for the organization.